**policy-monitor's timing recommendation**

The `policy-monitor` skill, part of the `ai-governance-legal` plugin in anthropics/claude-for-legal, includes a Timing section in the report it writes about a proposed AI practice in direct query mode. The advice depends on the severity of the gap. For a gap classed REQUIRED, where the policy would misrepresent practice, the text is: "Policy update should happen before this practice goes live — or immediately if it's already running." For a gap classed ADVISABLE, where the policy is silent, it is: "Can proceed; update at next policy refresh."